One kind of Claude API resource is declared as a whole directory and uploaded as a single bundle. Take `skills/pr-summary/`: at its root is a `SKILL.md` whose frontmatter sets `name: pr-summary` and a `description`, followed by instructions for summarizing a pull request. The `skills/` parent directory is a convention. `ant apply`, in `ant` CLI 1.30.0 and up, treats a directory built this way as a skill.